After a patent check on a medical packaging line, two follow-up requests arrive. The research lead wants help writing claims for the team's own workaround, and the finance controller wants a dollar figure for what an infringement suit could cost.

Both requests fall outside the `/ip-legal:fto-triage` skill in Anthropic's claude-for-legal ip-legal plugin, which offers a first look at potentially blocking patents. The skill does not draft patent claims, and it says the plugin as a whole "does not go there," routing that work to prosecution counsel. The research lead should take the workaround to them. The skill also does not assess damages exposure, on the ground that "Damages modeling is an expert's job." The controller gets no estimate from the triage and needs a damages expert for that number.